# How to add logging to a Python MCP server on stdio

This procedure applies to a Model Context Protocol (MCP) server written in Python that runs locally over the stdio transport.

**1. Pick the output channel.** Log to stderr (standard error). The host application captures everything a local stdio server sends there, with no extra setup. Keep log messages off stdout (standard out), because output on stdout interferes with protocol operation.

**2. Create a logger and a server.** Python's standard `logging` module does the job. Import `MCPServer` from `mcp.server`, create a module-level logger, and log inside each tool function:

```python
import logging

from mcp.server import MCPServer

logger = logging.getLogger(__name__)

mcp = MCPServer("reports")


@mcp.tool()
async def fetch_report(report_id: str) -> str:
    """Fetch a report by id."""
    logger.info("Fetching report %s", report_id)
    return f"Report {report_id} is ready."
```

The `@mcp.tool()` decorator marks the async function as a tool, and the `logger.info` call records each execution together with the report id.

**3. Cover the other important events.** Tool execution is one of five kinds of event worth logging on any transport. The remaining four are startup steps, resource access, error conditions and performance metrics.

**4. Leave protocol logging out of new code.** Sending logs over the protocol with `notifications/message` is deprecated as of MCP protocol version `2026-07-28`. When a logging route has to work on every transport and not only on stdio, OpenTelemetry is the option that covers all of them.